An engineer at a robotics company supports Windows and Linux workstations. A remote ticketing connector needs a different token script on each system, and she is unsure which settings may differ per system.

In Claude Desktop on 3P, this is `platformOverrides` in a `managedMcpServers` entry, which configures one MCP server. It replaces the entry's settings under `win32`, `darwin` or `linux`, and what it can repeat depends on the kind of entry. A local (`stdio`) entry can repeat `command`, `args`, `env`, `envHelper` and `envHelperArgs`. A remote or web search entry can repeat `headersHelper` (the executable that prints HTTP headers as JSON) and `headersHelperArgs`. Set `headersHelper` there only if the entry itself sets it too:

```json
"headersHelper": "C:\\Tools\\ticket-headers.exe",
"platformOverrides": {
  "linux": { "headersHelper": "/opt/tools/ticket-headers" }
}
```

A mistake under any operating system drops the server on all, and older app versions ignore the overrides and use the entry's values.